JavaScript, Python and Java developers can use an AWS-published library to produce a temporary bearer credential, known as a short-term API key, for Claude Platform on AWS. Such a library finds AWS credentials by way of the standard provider chain, and the token it hands back goes into requests in the form `Authorization: Bearer <token>`. On GitHub, look under the `aws` organization for `token-generator-for-aws-external-anthropic-js`, `token-generator-for-aws-external-anthropic-python` and `token-generator-for-aws-external-anthropic-java`.